**When is prompt caching *not* going to save much on the Claude API?**

On two kinds of workload. The first is one whose input is mostly unique per-request payload, for example a service that sends a different support ticket each time under brief fixed instructions. Unique payload can never be cached, so only the small shared part gets the cheaper cache-read rate. The second is a workload that is already well cached, where little cacheable input is still billed at the base rate. In both cases the savings ceiling, the most that further caching work could save, is small, and the estimate should say so. A low ceiling is no reason to switch off caching that already works, since caching is meant to stay on.